Suppose a company serves Claude to end customers A and B through one Google Cloud project with Enterprise Frontier Safeguards (EFS, in beta) turned on. If an issue arises with A, it can be isolated from B, because each request carries an ID that says which customer it was made for. That ID belongs to a user profile. Platforms offering EFS on Claude models on Google Cloud (Google managed) keep one user profile per end customer in their Anthropic organization and send its ID on every request for that customer.